**New to Claude's analytics endpoints. I tried adding `rbac_group_id` and then project tags to a working query, and each one broke it. What do those need?**

Each has a prerequisite in the Usage and Cost Analytics API (beta), and the request fails when it isn't met. `rbac_group_id` depends on teams: if teams aren't available to your organization, it returns an error.

For `claude_project_id` and project tags, both grouping and filtering return a `400` error unless you are a Claude Enterprise organization with access to project tags. Being on Claude Enterprise without that access isn't enough, and a Claude Console organization doesn't qualify. Keys that belong to a parent organization follow separate rules. The same project tag rules carry over when you include chat and session tags.